A minor upgrade of the Python client library for the Claude API can contain a change that is not backward compatible, even though the major version number stays the same. This is possible because the `anthropic` package reserves certain kinds of breaking changes for release in minor versions. The versioning scheme underneath, which the Anthropic Python SDK follows generally and with those exceptions, is Semantic Versioning, usually shortened to SemVer.